**What each `style` key accepts**

Each key of the `style` object in a Claude Code mod's `$.theme.set` call takes its own set of properties. `Text` and `Heading` accept text properties only, such as `fontSize` or `italic`. `UserMessage` and `AssistantMessage` accept text properties, box properties such as `backgroundColor` or `radius`, and `rotate`. `ToolUse`, which styles a tool call's row, accepts box properties plus `color` and `fontFamily`. The style shows in the Desktop app's Code tab with Claude Code v2.1.329 or later.